Testing a Claude Code mod's error handling requires making one of its calls, such as `$.store.get`, reject. A thrown error won't do it, since the test kit skips any stub that throws. For a call usually answered with `{ value }`, register a stub through `on` whose function is `() => ({ deny: 'the reason' })`, and the mod sees a rejection. The `deny` form can't force a rejection from `ui.status`, `ui.log`, or `ui.toast`, which don't reject.